**Keeping an unusual results folder and still getting the full report**

Eval output does not always arrive in the directory structure that the claude-api skill's hill-climbing loop writes. A project with its own folder arrangement can still see those runs in the full report viewer. Bridging the gap usually costs a few dozen lines of code that follow the skill's report schema. That code is called an adapter, and it is passed straight to `render()`. Only the full viewer, `build-report.mjs`, supports this path.